**Breaking a payroll week into kinds of hours**

Rosa owns a landscaping company with three crews. One week includes a holiday, two vacation days and a long Saturday, and she wants to see how the hours split up for each worker and each crew before payday.

The payroll-prep skill in Anthropic's small-business plugin, found in the GitHub repository anthropics/knowledge-work-plugins, covers this in its hours-totaling step. It tells Claude to compute six kinds of time: regular, overtime, double time, PTO (paid time off), holiday and unpaid time. The totals are built at three levels in order, first per person, then per crew, then for the whole payroll run.

For Rosa, that means each landscaper gets a breakdown across the six categories, each of her three crews gets its own totals, and the run as a whole gets a final set.